Suppose a license covers patents, copyrights and trade secrets, but its warranty of non-infringement mentions only patents. That mismatch leaves gaps. A related weakness arises when a warranty has no matching indemnity, which makes it "a promise without a remedy." Both observations come from `/ip-clause-review`, the IP clause review skill in the ip-legal plugin of Anthropic's claude-for-legal repository, where they explain why warranties are compared with the grant and indemnities with the warranty.